Darnell is preparing to meet investors about his language-tutoring web app. He wants a video of the product for his slides, and later another one to welcome new users. He is unsure whether a tool known for demos covers either need.

The Screen Browser plugin in the Claude marketplace includes a component named screenbrowser, and its description covers both. It reads: "Record a video of a web app with Screen Browser: a demo, tutorial, walkthrough, promo, onboarding or launch video, or a video for a pitch deck." Darnell's investor clip matches the pitch deck case, and his welcome clip matches the onboarding case.

The description also says when the component applies: it is to be used when someone asks to make a video of their app. A request from Darnell to make a video of his tutoring app is the kind of request that the description names.